When Claude API calls that used to succeed begin returning HTTP 401 with `authentication_error`, one cause to check is whether the Developer API key has passed its expiration. If it has, the fix is a newly created key. There is no way to reactivate the expired one, and deletion is all that remains possible for it.